**I'm the admin for our Claude Code rollout. If I push a CLAUDE.md through server-managed settings, will everyone get the security approval dialog?**

Not for the CLAUDE.md alone, as of Claude Code 2.1.260. That release changed server-managed settings so that a managed CLAUDE.md, delivered through the `claudeMd` setting, no longer triggers the security approval dialog.

The exemption is narrow. Four kinds of setting still require approval: hooks, shell-command settings, sandbox settings, and unsafe `env` settings. If your managed settings include any of those next to `claudeMd`, they continue to need approval just as before 2.1.260.